**Respond in all channels as a fix for inherited switches**

**Respond in all channels** sits at the top of the **General** tab on Claude Tag's **Slack** page, which opens from the **Slack** row on the **Channels** tab. If a Slack channel's **Enable Claude Tag in this channel** switch is off because it is inherited from the **Slack** page, an Owner or a Claude Tag admin can turn on **Respond in all channels** instead of editing the channel. The effect is wider than one channel: Claude also comes back on in every other channel that inherits the switch from the **Slack** page.